Rafael, a budget analyst, keeps a spreadsheet about his team's Claude spending caps, with hand-filled columns for an expiry time and a revert-to value. He would like to pull those values from a system instead of typing them in.

The Claude API's Get Spend Limit Increase Request endpoint, `GET /v1/organizations/spend_limit_increase_requests/{spend_limit_increase_request_id}`, shows matching fields. In its example response, the `spend_summary` object holds an `auto_raise` object:

```json
{
  "auto_raise": {
    "expires_at": "2019-12-27T18:11:19.117Z",
    "reverts_to": {
      "amount": "50000",
      "type": "amount"
    },
    "spend_limit_increase_request_id": "spend_limit_increase_request_id"
  }
}
```

It has three members: `expires_at`, a timestamp; `reverts_to`, an object shown with `amount` `"50000"` and `type` `"amount"`; and `spend_limit_increase_request_id`. Rafael's import reads `spend_summary.auto_raise.expires_at` for one column and `spend_summary.auto_raise.reverts_to.amount` for the other, remembering that the amount arrives as a string.